The advisor tool on Claude Platform on AWS is in beta for both the Messages API and Managed Agents. It lets an executor model consult an advisor model mid-generation, and it supports Claude Fable 5.2, Fable 5.1, Fable 5, Opus 5.6, Opus 5.5, Opus 5, Opus 4.8, Opus 4.7, Opus 4.6, Sonnet 5.6, Sonnet 5.5, Sonnet 5, Sonnet 4.6, Haiku 5.5 and Haiku 4.5. Unlike the Claude API list, this one includes no Claude Mythos models.